# Decision guide: acting on a ledger.py verdict in /math-proof:siege

In the `/math-proof:siege` skill of the math-proof plugin for Claude Code, a judge sub-agent plans each round, and a check command follows. SCRIPT stands for the skill's ledger.py script, DIR for the run directory and {CAP} for the round's cap on queries:

```
SCRIPT check DIR {r} {CAP} {MIN_ROUNDS} {attempt}
```

The script numbers the round's ledger lines, appends them to DIR/ledger.md, and prints exactly one verdict line. Its first word decides the next move.

| Line begins | Next action |
|---|---|
| `WAVE n FLOOR f` | Copy DIR/round{r}_summary.md over DIR/summary.md and launch workers on DIR/round{r}_q1.md … DIR/round{r}_q{n}.md. The number f is the fewest queries that may come back answered or partial. |
| `CONCLUDE` | Copy the summary the same way, record the verdict line in state.md, and leave the loop for the proof tail, the steps that produce proof.md. |
| `RETRY: <correction>` | Relaunch the plan judge as the next attempt, with the correction as the first paragraph of the brief, then check again. |
| `TAIL: <reason>` | Planning failed three times, so go to the proof tail. If there is no summary.md and no .answer.md or .partial.md file at all, stop and report. |

A line beginning `ERROR:` is not a verdict. It means the command was malformed: DIR must come first as an absolute path, followed by the four numbers. Running the corrected command does not use up a plan attempt.

WAVE and CONCLUDE carry one more duty. If the accepted plan reply has a sentence beginning "Goal change:", meaning the judge replaced, raised or came back to a goal, the skill has Claude quote it to the user and record it in state.md. The notice goes in the same message as the next tool call, since a text-only message would end the turn.